# Worked Example: Building Request URLs for the Zoom Cobrowse SDK API

A developer wants to write out the full URL of every operation in the Zoom Cobrowse SDK API. The example uses `cobrowse-sdk-api.md`, the reference in the rest-api skill of the partner-built Zoom plugin in Anthropic's knowledge-work-plugins repository.

**Start from the base URL.** The reference gives it as `https://api.zoom.us/v2`, and each endpoint path is appended to it.

**Write the two listing requests.** Live sessions and past sessions have separate endpoints. The first line below is the operation with the ID `Listlivesessions`, and the second is `Listpastsession`.

```
GET https://api.zoom.us/v2/cobrowsesdk/live_sessions
GET https://api.zoom.us/v2/cobrowsesdk/past_sessions
```

**Write the two requests about one session.** Both paths contain the placeholder `{sessionId}`, which stands for the session in question. The shorter path is `Getasession` and gets the session's details. Adding `/users` gives `Listsessionusers`, which lists the session's users.

```
GET https://api.zoom.us/v2/cobrowsesdk/sessions/{sessionId}
GET https://api.zoom.us/v2/cobrowsesdk/sessions/{sessionId}/users
```

**Confirm the paths.** The canonical source that the reference names is the OpenAPI JSON at https://developers.zoom.us/api-hub/cobrowse-sdk/methods/endpoints.json, so the developer can compare the four paths with that document.

**Look up scopes before implementing.** A correct URL does not settle permissions. According to the reference, scope names are defined per operation and frequently use granular names. The developer therefore opens the Zoom API Hub operation page for each of the four operations and notes the exact scopes listed there.